In revision 2026-07-28 of the Model Context Protocol (MCP) specification, the Deprecated state described a feature that was still part of the specification but had been scheduled for removal under the feature lifecycle and deprecation policy. A deprecated feature had not been taken out yet, but new implementations should not adopt it. To see everything that currently holds this status, consult the deprecated features registry, which tracks each feature in the Deprecated state.